Using a supported model such as `claude-opus-5-6` is necessary but not sufficient for a Claude refusal to hand back something redeemable on a fallback model. The request needs cache reads or continuable output, and some refusal categories add conditions. It also has to run outside a batch and without `resumption`, which has its own path of resuming on another model. A refusal that comes after a schema-mismatched tool call is excluded too. Miss any of these and `stop_details.fallback_credit_token`, from Claude Platform's fallback credit beta, stays `null`.